**Claude Code Base Action: debugging**

Claude Code Base Action is a GitHub Action that runs Claude Code in GitHub Actions workflows. Its contributing guide suggests three ways to debug it. In development, contributors can use `console.log`. For runtime issues, they can check the GitHub Actions logs. For verbose output from a local run, they can call the `act` tool with the `-v` flag:

```bash
act push -v --secret ANTHROPIC_API_KEY="$ANTHROPIC_API_KEY"
```